**Worked example: finishing a breakout with a good trap**

Priya maintains a copy of anthropics/agent-sdk-workshop, the hands-on materials for the Claude Agent SDK in Python. She is adding a breakout, an exercise where attendees build an agent by picking pre-built tools and writing prompts. Her mock data and `config.py` are drafted, and the edge case comes next.

In this repo, an edge case is a scenario in which the obvious move is wrong. Priya studies ticket T-1050 in the customer-support breakout. The customer reports a duplicate charge and asks for a refund, but the account is past-due, so both charges are legitimate: one catch-up and one current. A lazy prompt produces a bad refund, and a prompt that verifies before acting produces the correct explanation.

She builds a similar trap for an inventory scenario. A product looks ready for reorder, yet another record shows that it is being discontinued. She makes up the supplier, the buyer and the warehouse service, since all companies, people and services in the repo's mock data are fictional.

Her README then covers three things: the scenario, test prompts, and "what to tinker with". One test prompt leads straight to the discontinued product. With the README written, she adds the breakout to the table in `02-breakouts/README.md`.

Before committing, she runs `git status`. Her `.env` file does not appear, because the repo's `.gitignore` covers `.env`, `memory_store.json` and `__pycache__/`.